**Keeping other organizations out of your Claude Tag AWS role**

Every organization using Claude Tag gets tokens from one issuer with one audience, so neither value can keep another organization from signing in to your IAM role. Only the token's subject separates them. Match it as `wimse://identity.anthropic.com/org/<your organization ID>/agent/*`, with the `*` covering just the final agent ID and no wildcard anywhere ahead of `/agent/`. A prefix tested with `StringEquals` will never match, so it has to be tested with `StringLike`. This check is the trust policy's `sub` condition, keyed `identity.anthropic.com/agents:sub`.